Rather than repeat the same settings for every built-in capability, Fatima, who manages developer tooling at a game studio, wants one baseline for all of them and an exception here and there.

The `anthropic_beta_agent` resource, which defines a Claude Managed Agents agent in the Anthropic Terraform provider (public beta), separates those two needs inside `tools.agent_toolset_20260401`, one of the blocks allowed in its `tools` list. That block has two optional attributes. `default_config` is the default configuration applied to all tools in the set. `configs` is a list of per-tool configuration overrides. Fatima's baseline belongs in `default_config`, and each exception becomes an entry in `configs`. Since both are optional, either can be left out, and the block can even be empty. This version contains a single override and no `default_config`:

```terraform
resource "anthropic_beta_agent" "build_helper" {
  model = { id = "claude-opus-5-5" }
  name  = "Build Helper"
  tools = [{ agent_toolset_20260401 = {
    configs = [{ bash = { enabled = false } }]
  } }]
}
```